### Is my fragment buffer necessary?

*I wrote a helper that appends every `partial_json` piece to a string and parses the JSON at the end, because I took that to be the only way to get tool arguments from a streamed Claude API response in Ruby. It feels fragile.*

You can delete the helper. The Anthropic Ruby SDK gives you the parsed tool input on the accumulated message, the final message available after the stream ends. Go through its content blocks, pick those whose `block.type == :tool_use`, and read `block.input`:

```ruby
# stream comes from client.messages.stream, created with tools:
stream.accumulated_message.content.each do |block|
  puts block.input if block.type == :tool_use
end
```

The `partial_json` fragments remain useful for watching input arrive, but assembling and parsing them yourself isn't required.